Serverless and distributed are the two qualities that the Databases on AWS plugin's listing attaches to the SQL offering it helps developers build applications with. The listing, found in the Claude plugin marketplace on claude.com, uses them while describing the plugin's dsql component, next to tasks such as managing schemas and loading data. The offering that the description refers to is Aurora DSQL.